Preserved thinking affects input charges as well as context. The feature determines which thinking blocks from earlier turns a supported Claude model can use. Blocks that are usable stay in context, and the Claude API bills them as input. After a model switch, a block that the new model can't read is dropped for that request and isn't billed. Claude Opus 5.5, for example, can't read Claude Fable 5.1's blocks, so they aren't billed on a request to Claude Opus 5.5.